**Accepted values for a subagent's `model` field**

The `model` field of a Claude Code subagent definition takes three kinds of value:

- A model alias: `sonnet`, `opus`, `haiku`, or `fable`.
- A full model ID that the `--model` flag accepts, such as `claude-opus-5-5` or `claude-sonnet-5`.
- `inherit`, which selects the main conversation's model. For a nested subagent (one spawned by another subagent), `inherit` selects the spawning subagent's model instead.

```yaml
---
name: code-reviewer
description: Reviews code changes
model: claude-sonnet-5
---
```